Developers on Microsoft Foundry, Claude Models on Google Cloud (Anthropic managed), Claude Platform on AWS or the Claude API can have the server briefly retain a conversation and send only new messages each turn. On all four platforms the capability is in beta. The response is still the usual message. Two additions to a Messages API request enable it: the beta header `message-threads-2026-08-12` and a `thread` parameter, such as `"thread": {"type": "create"}`. The feature is named message threads.